When Amara, a solo general counsel at a robotics startup, first asked an AI tool to check an NDA, she got a generic checklist that ignored her company's actual positions on term length and governing law.

In Claude Cowork, a working folder supplies that context. Amara puts her standard mutual NDA template and her NDA playbook in one folder on her machine, for example `NDAs / Intake` holding `standard-mutual-nda.docx` and `nda-playbook.pdf`. In the Claude desktop app she clicks **+ Add folder** and selects it. Claude reads from that folder and writes the triage card, its result for the NDA, back to the same place. Because the template and playbook sit there, the phrase "our standard" in her prompt means her company's own positions on term, law and carve-outs.